**Q: If I give the BigCartel Sales & CRO Skills - Automations.app plugin my shop link, I get back a prioritized list of fixes rather than a loose pile of tips, right?**

Right, that is how the plugin's Claude marketplace listing describes its `audit-big-cartel-store` skill. The skill takes a Big Cartel shop URL and audits it for sales and conversion friction, meaning the obstacles that keep visitors from buying. It looks across the home, collection, product and cart pages, plus the public checkout entry. The output is "a ranked, evidence-backed action list," so the recommended actions come in order and with evidence behind them.